**Q: What will actually come out of an MCP stdio server's stdout, and does each request get its own stream?**

A: Everything arrives on one shared channel, one message per line, with no per-request streams. In the stdio transport of the Model Context Protocol (MCP), specification version 2026-07-28, the server writes three kinds of messages to `stdout`:

1. Responses to client requests, which you match to the request by JSON-RPC `id`.
2. Notifications that relate to an in-flight request (one still being processed), such as `notifications/progress` and `notifications/message`.
3. Notifications delivered for an active `subscriptions/listen` request.

Your client's reader has to handle all three types, since they share the same `stdout` stream.